"Order" is the fifth question in the Presentation Pass Prompt of Anthropic's math-olympiad skill, which tells a fresh subagent how to rewrite a verified proof. The sequence it prescribes is the main statement first, then the one idea that makes it work, then the details. It also says to isolate the genuinely clever step, noting that "there's almost always exactly one", and to let everything else be obviously routine by contrast.